**Q: I learned that the MCP code for a missing resource is `-32002`. A colleague says `-32602`. Did one of us transpose a digit?**

Neither of you made a typo. Your number is the older one. When the Model Context Protocol proposal SEP-2164 was written (created 2026-01-28), the MCP specification did recommend `-32002` for resource not found. SEP-2164, now Final, replaced that recommendation with `-32602` (Invalid Params) so that the specification lines up with the JSON-RPC standard.

On the server side, use `-32602`. If you maintain a client, the proposal's migration path says clients SHOULD treat both `-32602` and `-32002` as resource not found during the transition. The current MCP specification and changelog are the authority on today's requirements.